The `display` field on the Claude API's thinking configuration decides what streams during the thinking phase, the period in which the model reasons before writing its answer. It matters because a streamed response from a model that thinks first can open with seconds of nothing. The accepted values, the defaults and the supported models are listed in Anthropic's Thinking documentation, which should be checked before the field is set.